Product, technical and implementation questions about Infobip can be taken to Infobip's API guides, setup instructions, release notes and product documentation. A Claude marketplace plugin makes those four kinds of material available to find, browse and reference directly from Claude, and its listing describes it as useful for answering such questions quickly. That plugin is called Infobip Documentation.